**Allowed websites list from the Claude Science app**

The list of allowed websites that a member had in the standalone Claude Science app can be passed along during the move to Claude Science (beta) in Claude. The member sends the list to their organization's admin, and the admin can then add those sites for the organization. Adding the sites is therefore the admin's step, and the member's part is supplying the list.